A recipe schema might hold an array of ingredient objects inside an outer object. For Claude to follow it through JSON outputs (`output_config.format`) or strict tool use (`strict: true`), both levels have to be closed to undeclared keys. The keyword that closes them is `additionalProperties: false`:

```json
{
  "type": "object",
  "properties": {
    "ingredients": {
      "type": "array",
      "items": {
        "type": "object",
        "properties": {"name": {"type": "string"}},
        "additionalProperties": false
      }
    }
  },
  "additionalProperties": false
}
```

Claude structured outputs require it on every object and support no other value for it.